**respx mocks ignored even with alias_httpx() in conftest.py**

*I'm mocking Anthropic Python SDK requests in `pytest`. The SDK uses the `httpx2` fork, so I put `httpx2.alias_httpx()` at the very top of `conftest.py`. `respx` still doesn't intercept anything. Isn't that early enough?*

It isn't. `httpx2.alias_httpx()` makes `import httpx` resolve to `httpx2`, but it has to run before anything imports `httpx`. The `respx` and `pytest-httpx` plugins import `httpx` ahead of `conftest.py`, so a call there comes too late.

Move the call into a small module of your own, under any name you like:

```python
# alias_setup.py
import httpx2

httpx2.alias_httpx()
```

Then have `pytest` load that module first with the `-p` flag:

```bash
python -m pytest -p alias_setup
```

The same approach works whether you mock with `respx` or with `pytest-httpx`.